**Enabling a requested connector and approving those waiting**

Members of an organization can ask for a directory connector and then wait for a decision. To enable that connector for the organization and, in the same call, approve all the members waiting on it, a client of the beta Claude API sends a `POST` ending in `approve`. The endpoint's name is Approve Connector Request:

```
POST /v1/organizations/connector_requests/{directory_connector_id}/approve
```